Dmitri overrode one setting for a single call in his research bot, and that call's reply stopped early. Before continuing, he used the tool runner to set the value back to what the conversation was created with, yet the override still went out.

This follows from how message threads (beta) in the Anthropic TypeScript SDK resume a reply, with `resumption` enabled and the `resumption-2026-10-08` beta. The stopped call's params carry over unless they are changed. A tool runner's `setMessagesParams()` can change them, but it does not count two cases as changes: going back to the thread's own value, and a value that was edited in place.

For both cases Dmitri uses `thread.update()`. He also keeps such edits rare, because the API rejects a resume that changes most params.